**Getting from an unreadable message to its Transcript**

With 7 days to respond to a Safety Case, a message that the Safety Cases API won't return needs a second route. A workspace that has a Case bucket may hold the message's Transcript there, and your own logs are the fallback when there is none. The 7-day period holds whichever you use. To find the Transcript's location in the bucket, open the Safety Case file and read `transcripts[].object_key`.